Owen has just rolled out settings that should send coding-assistant activity to his company's SIEM, and the search screen is still empty. He needs a quick test that tells him whether the export works. In Claude Code, he opens a session running under the SIEM configuration, submits a prompt, and then searches the SIEM for the `claude_code.user_prompt` event. Finding it confirms that events arrive.

If nothing shows up, he restarts Claude Code with a debug log:

```bash
claude --debug-file <path>
```

In the log written to that path, he looks for `[3P telemetry]` export errors, where 3P stands for third-party. Lines that begin with `[Anthropic telemetry]` concern Anthropic's separate operational telemetry and do not point to a problem in his setup.